A product manager for a recipe-scaling app wants a chart of how many bakeries Anthropic limited in each of the past six months. The developer queries today's records and finds only the limits still in force.

The bakeries' records are Claude Platform user profiles. Their `enforcement_actions` field lists open enforcement actions only, meaning current restrictions or bans. It is empty when nothing is open, and an action drops off once it ends. `enforcement_status` condenses the same open actions into one value: `unrestricted`, `restricted` or `banned`.

Building the chart means storing actions as they are read. Both fields come back in create, retrieve, update and list responses, so the app can save each action with its `enac_` ID and `opened_at` time whenever it sees one. On Claude Platform on AWS, these fields don't always report actions.